**My Claude Code mod keeps a counter in a variable at the top of the file, and it keeps jumping back to its starting value while I work on the code. What am I doing wrong?**

That variable is module-level, and Claude Code re-initializes a mod's module-level variables each time the module reloads. Whatever the counter had reached is replaced by the initial value in your code. Move any value that has to survive a reload into `$.state` or `$.store`. If you choose `$.state`, keep in mind that it has resets of its own: the `/clear`, `/resume` and `/branch` commands each return `$.state` to its defaults, so a saved value has to be loaded again in a `classic.SessionStart` hook.